The Reports pattern in the Zoom plugin's guide "Retrieve Meeting Details and Subscribe to Events" calls three Zoom REST endpoints under `https://api.zoom.us/v2`, each with a Bearer access token. `/meetings/{meetingId}` returns meeting metadata, `/past_meetings/{meetingId}` returns past meeting details, and `/report/meetings/{meetingId}/participants` returns the detailed participant report, whose list is found in `response.data.participants`.

```javascript
const response = await axios.get(
  `https://api.zoom.us/v2/report/meetings/${meetingId}/participants`,
  { headers: { 'Authorization': `Bearer ${token}` } }
);

return response.data.participants;
```